**I'm writing our rollout checklist for Claude Models on Google Cloud (Anthropic managed). Finance mentioned that we have a discount. Where in the list does that go?**

Put it at the very top, ahead of the Google Cloud Marketplace subscription. A customer with an existing discount should contact an account representative before starting any of the setup steps. Either your Anthropic representative or your Google Cloud representative is the right person to ask.

The order matters because discounts can't be applied to past usage. If your team subscribes, enables the services and starts sending requests first, the discount can't be added to that usage afterward. A sensible checklist therefore reads: talk to the representative, then subscribe in Marketplace, enable the services, set up the Anthropic organization, and open the Claude Console.